**My agent has to read something on a website and then paste it into a desktop app. Do I need two separate Claude requests for that?**

One request is enough. The Python and TypeScript SDKs each have a browser toolset (Claude operates webpages) and a computer toolset (Claude operates a desktop through screenshots, mouse and keyboard), both in beta. Create an instance of each and pass the two together in `tools`, as in `tools=[browser, desktop]` in Python.

You don't write routing code if you use the SDK's tool runner, which runs the agentic loop. Every call Claude makes carries a `toolset_name` of either `browser` or `computer`, and the runner hands the call to the instance with that name.